`ant models list` with a leading `!` is the workaround for expired Anthropic CLI logins when Claude Code's Bash sandbox is on. A sandboxed call can't save a renewed token, and the user may then have to sign in again. Once the `expires` time in `ant auth status` has passed, the user should type this in Claude Code first, because `!` runs the command outside the sandbox:

```
! ant models list
```